Stopping a workflow run goes through the agent in Claude Managed Agents (beta). A workflow run is the execution of a program that the agent wrote, and the server runs it in the background, with each of its agents working in a session thread. To stop those threads, ask the agent to stop the run. When the agent does so, the run's last event, `workflow_run.status_ended`, carries the result `{"type": "stopped"}`, though that result can have other causes, such as the session being archived.